An operations analyst at a software agency charts agent activity per workspace. Her chart shows new agent notes under the default workspace, although she knows that the store holding them was set up elsewhere, and she suspects a bug.

The data comes from `platform_memory_created` activities in the Claude Compliance API feed, `GET /v1/compliance/activities`, which record the creation of agent memory documents. The optional `workspace_id` there, such as `"wrkspc_01HX..."`, is the workspace the request was scoped to. For organization-scoped credentials, that is the organization's default workspace. When the memory store is account-scoped, the value may differ from the workspace the store was created in.

Her chart therefore shows request scope, not the store's origin. To count new memories per store, she groups by `memory_store_id` instead, and she allows for `workspace_id` being missing or `null`.